**Q: How does a domain entry that needs approval behave in Claude Tag? I expected a third action type next to allow and block.**

There's no third type. In the Claude Tag API, `action` is either `{"type": "allow"}` or `{"type": "block"}`, and an entry with an approval requirement appears as a block entry. It also refuses requests the way a block entry does.

Since the API can't set an approval requirement, such an entry is read-only: `read_only` is `true`, and updates or deletes return `400` with `domain_read_only`. No field separates it from other read-only block entries, so code can't identify approval entries from the response. The Claude Tag API is in beta and available only to Claude Enterprise organizations.